A developer decides that when the `ant` CLI finds more than one set of credentials, a different one should take priority. He edits the function that holds the ordering and considers the job done.

`REVIEW.md` in anthropics/anthropic-cli says two more places must follow. Its repository-specific rules have reviewers report as Important, alongside functional bugs, a change to the credential order in `getDefaultRequestOptions` that `warnIfMultipleAuthSources` and `credWinner` in `authStatus` do not also make.

A complete patch therefore changes the order in three places:

- `getDefaultRequestOptions`
- `warnIfMultipleAuthSources`
- `credWinner`, in `authStatus`

His pull request touched only the first, so a reviewer would flag it until the other two carry the same new order.